The latest version of the Anthropic SDK includes the types that async tools on the Messages API need. One covers the `status` field of a `tool_result` block, whose value `"running"` leaves a slow call open for a later result. The other covers the wait tool, which Claude calls when it has nothing else to do or say until a result arrives. An older installed SDK may lack both, so use the latest version when building with async tools.